Qlane is a connector listed in the Claude marketplace. Its job is to run an application and test it in a real browser. The listing's tagline divides the work between code generation and testing: "AI writes your code. Qlane runs the app and tests it." The marketplace page offers an "Add to Claude" link for the connector.